Installation preferences control how each plugin in a Claude organization marketplace (Team and Enterprise plans) reaches members. There are four. "Installed by default" pre-installs the plugin for all members, who may turn it off. "Available to install" lists it on the Discover tab, where members add it themselves. "Not available" hides it entirely, which helps when staging or deprecating a plugin. "Required" pre-installs it for everyone and gives members no way to remove it.